**`top_p` and `top_k` share the fate of `temperature`**

`top_p` and `top_k`, like `temperature`, are sampling parameters that Claude API version `2026-10-21` removes. A Messages request or Message Batch request containing any one of the three fails with a 400 error. The value makes no difference, and a parameter set to its own default is refused as well. The latest major versions of the Anthropic SDKs and the `ant` CLI have dropped all three, so they cannot be set there either.